**Q: Do I have to decide up front whether Claude Code asks me before doing things? Some days I want to approve everything, and other days I just want it to ship.**

No, you can change your mind as you work. Claude Code has permission modes, which set how much Claude may do without asking you, and pressing **Shift+Tab** cycles through them. The three you'll use most are:

- **default**: Claude asks before risky edits or commands.
- **acceptEdits**: file edits and common filesystem commands go through, while other shell commands still get a check.
- **plan**: Claude proposes, and you approve before anything changes.

Those three are the most used modes rather than the full list, so don't assume that Claude Code has only three.